**Q: If I configure nothing about mods in Claude Code, can my users run them?**

They can. When an organization has no mod settings of its own, mods are on, which is the default in Claude Code v2.1.286 and later. A mod is a plugin that runs code inside Claude Code with the installing user's permissions and without a sandbox. Users have two ways to bring one in. They can install a plugin containing a mod from any marketplace that your plugin settings allow, or they can load one from a directory with the `--plugin-dir` flag. To refuse users' mods, set `allowManagedModsOnly` in managed settings.